**Fetching more than 1000 events from an Amazon Bedrock session**

One response from the beta Amazon Bedrock List Events endpoint, `GET /anthropic/v1/sessions/{session_id}/events`, contains at most 1000 Managed Agents session events, and 1000 is also the page size when none is requested. Smaller pages come from setting the `limit` query parameter. To continue past the current page, copy the `next_page` value out of the response and send it as the `page` query parameter. That cursor is opaque, so pass it along exactly as received.